**Worked Example: A Session With KitScout**

Consider a developer who has added KitScout, a plugin from the Claude Marketplace (claude.com/marketplace/plugins/kitscout), and has an idea for something new. The steps below follow what KitScout's listing says the plugin does.

Before building starts, KitScout is described as doing research first. It weighs every route to the goal, and one of those routes is not building anything at all. Its questions to the developer are limited to what only the developer knows.

Suppose the project goes ahead and the developer wants to connect an app to their agent. That request falls under the find-agent-tools skill, which also covers questions about which tool, MCP server, Agent Skill or Claude Code plugin suits a product or task. The same skill applies if the developer spots a tool on the web and is about to install it. By the listing's account, KitScout finds the right MCP server, skill or plugin for each step and verifies it.

Later, the developer wonders whether their existing setup still works and asks for a check. KitScout reviews the agent tools a user already has when the user asks, and the check-my-stack skill performs that review. It looks at installed MCP servers and Claude Code plugins, flags any that fail to connect on this machine, and flags any that are archived, deprecated, renamed, abandoned or down. It also suggests replacements.